**`shared.sentence_frames` in science lessons**

`shared.sentence_frames` is a field of `differentiation.json`, which the `k12-lesson-differentiation` skill in Anthropic's GitHub repository anthropics/k12-teacher-skills writes when it adapts a lesson into tiered versions. Under the science mapping, the field holds CER frames, meaning sentence supports for Claim, Evidence and Reasoning. Three conditions apply: the frames are plain text, their blanks are sized for handwriting, and they are placed with the task's writing space.

```
shared.sentence_frames: CER frames as plain text with blanks sized for handwriting, placed with the task's writing space
```